An analyst preparing a supplier comparison in Cowork keeps adding "please double-check this" to her requests, while for quick rewording jobs she wishes Claude would simply answer.

The effort setting fits both needs, and she can choose an effort level in Cowork, Chat and Claude Code. It partly determines how readily Claude reaches for more context, a decision Claude makes on every turn.

At higher effort, Claude is more likely to search, read and check before it answers. That usually produces a better answer, and it also means a bigger context window, the material held in the conversation. At lower effort, a direct answer is more likely.

For the supplier comparison she would raise effort and accept the added context. For rewording a sentence she would lower it. Effort shifts the likelihood and is only one influence, so neither level guarantees a particular behavior.